Oksana analyzes data for a software team and is most comfortable answering questions with SQL. She would like each action Claude Code is about to take recorded as a table row that she can query later. A hook, meaning a script that Claude Code runs on an event, can write those rows. The database logging example in the advanced reference of plugin-dev's hook-development skill (anthropics/claude-plugins-official) does it like this:

```bash
#!/bin/bash
input=$(cat)

# Log to database
psql "$DATABASE_URL" -c "INSERT INTO hook_logs (event, data) VALUES ('PreToolUse', '$input')" \
  2>/dev/null

exit 0
```

The script calls `psql "$DATABASE_URL" -c` with one INSERT statement. The `event` column of the `hook_logs` table receives the event name 'PreToolUse', and the `data` column receives the raw hook input. Error output from `psql` is discarded with `2>/dev/null`, and the script ends with `exit 0`, so it records without blocking anything.